Tracing backward from a private Model Context Protocol (MCP) server, the hop just before it is Anthropic's proxy, which picked that server by hostname. Before the proxy comes cloudflared, an open-source connector from Cloudflare that brought the traffic in from Anthropic. Although they come from two vendors, you host both in your network. In MCP tunnels on Claude Platform, a research preview, the pair is known as the tunnel stack.